**How to build an edit history for a Claude Tag credential whose ID changed**

A credential in a Claude Tag Bundle may be edited by a script using the Claude Tag API (beta, Claude Enterprise organizations only) and by an admin in claude.ai. Its `id` can also change along the way. These steps assemble one history from the Activity Feed.

**1. Run one query.** API edits and claude.ai edits record the same events, so separate searches are unnecessary. Keep in mind that a few changes are exceptions, notably replacing a secret.

**2. Collect every ID the credential has had.** `ccr_agent_proxy_credential_rotated` is recorded when a secret is replaced outside the API. Its `previous_credential_id` is the `id` before the change and its `credential_id` is the `id` after. Link these to connect the older and newer IDs.

**3. Gather the credential edits.** `ccr_agent_proxy_credential_updated` marks a change of name, hosts, or `auth`. Match on `credential_id`.

**4. Gather the rule edits.** A proxy rule here means the hosts and paths that get the credential. `ccr_agent_proxy_rule_updated` marks a change to those hosts or paths. Match on `injected_credential_id`.

**5. Merge duplicates.** A hosts change records one event from step 3 and one from step 4. Present them as a single edit.

**6. Place the leftover rule events.** When a rule event names no credential, take its `rule_id` and find the `ccr_agent_proxy_rule_created` event that shares it, if the feed recorded one. That event's `injected_credential_id` identifies the credential, and it is unset for a domain entry. Compare the value with `previous_credential_id` on later rotation events; a match means the new `id` is that rotation event's `credential_id`.